C2PA signing on code execution files is automatic on the Claude API. A C2PA Content Credential is a cryptographically signed manifest placed in a file's metadata. It applies when Claude produced the file in the code execution sandbox, the file is an image, video, or audio file in a supported format, and you download it through the Files API. Your requests stay as they are, and so does the code that handles the response.